A doctoral candidate uploads draft thesis chapters to her university-provided Claude account and talks through revisions there. She wonders whether anyone at the university could ever obtain that material.

Under Claude for Education, it is possible. The university's Primary Owner, the designated person who manages the account and all associated data, can request access to a user's data through data exports. An export may contain her conversations with Claude, the files that she uploaded and her usage patterns. One condition applies: Primary Owner Data Exports are disabled by default on Claude for Education. Before exports are available, the Primary Owner has to contact Anthropic support to request and enable access. Her chapters and chats are therefore the kind of content that an export may include once that access is enabled.